**DNS lookups and node ports as remaining paths**

Data can ride out of a self-hosted Claude Managed Agents (beta) sandbox inside a DNS lookup even when connections are limited to port 443 on listed hosts. That limit is the `fqdnGke` egress mode, offered on Google Kubernetes Engine (GKE) with Dataplane V2. A separate opening exists on all clusters, GKE or not, because network policies do not extend to the ports on which the cluster's nodes listen. Both are limits of the egress controls in the `cma-sandboxes` Helm chart.